**Q: The /math-proof:siege judge has to fill every slot in the commit wave, right? So there are always MAX_COMMIT queries?**

No. In the math-proof plugin's siege skill, `{MAX_COMMIT}` is a ceiling. The SELECT BRIEF tells the judge to select at most that many routes for the commit wave, the last round of full proof attempts, and adds that "fewer is fine — only routes with something concrete." Concrete means something like a named lemma chain or a specific construction toward the goal. A run that produced only two such routes can commit just those two. The judge writes one query file per chosen route in the run directory DIR, numbered in order: `DIR/r3_q1.md`, `DIR/r3_q2.md`, and so on.